**How the evening wrap knows what the morning planned**

To report what slipped, an evening wrap in Claude Cowork needs to see the morning's plan, and a Monday briefing needs earlier days on hand to review the past week. The "Daily bookends" workflow meets both needs by saving every briefing and wrap to one place, in files named by date as `YYYY-MM-DD.md`. That place is a folder called Daily, which the user creates and sets as Claude's working folder.